`UserMessageParam` is one of the role classes in the Claude API PHP SDK for API version `2026-10-21`, alongside `AssistantMessageParam` and `SystemMessageParam`. A role class sets `role` on its own, so its `with()` method takes none:

```php
UserMessageParam::with('Hello, Claude');
```

Calls to `fromArray()` and `withContent()` go on these classes too. `MessageParam::fromArray()` and `(new MessageParam())->withContent()` now throw "Call to undefined method".